"Building AI agents for financial services" (Anthropic, October 30, 2025) advises starting with AI agents that handle one straightforward task. Its examples are flagging unusual transaction patterns, monitoring compliance deadlines and automating document classification. The article treats low-risk deployments as learning experiences. Teams gain a practical understanding of agent capabilities, limitation patterns and integration requirements, and technical staff learn to fine-tune prompts and monitoring systems before the organization takes on higher-risk use cases.